**Our dashboard marks a Claude project upload as "checked by Inference hooks" whenever there's no not-checked reason on the record. Safe assumption?**

No, that logic will overcount. In the Compliance API activity feed (`GET /v1/compliance/activities`), `inference_hooks_not_checked_reason` on `claude_project_document_uploaded` and `claude_project_document_updated` gives the reason content was stored with no verdict from the Inference hooks endpoint. It is absent when the content was checked, but absence does not prove that a check ran.

The field is also missing in four other cases: in shadow mode, when the Inference hooks rollout percentage left the content out, where no check applies to the upload, and on records from before the field existed. A more accurate dashboard label for those records is "no reason recorded".